The graphing skill, part of Anthropic's claude-tag-data-viz plugin, teaches that the shape, count and meaning of the data drive the choice of chart. It pairs trends over time with lines or day bars, ranked categories with horizontal bars, and correlation with a scatter, and it allows a pie for parts of a whole when there are few slices. These pairings are not limits. The skill says that stacked areas, dual axes, small multiples and annotated thresholds "are all just code you write."